Claude Models on Google Cloud (Anthropic managed) is an offering for building agents on the Claude Platform. Anthropic lists four things those agents can do: work with files, run code, use skills and handle long-running tasks. Teams build them from the Google Cloud account that they already run. This description comes from Anthropic's page for its November 17, 2026 webinar with Google Cloud.